**Files API billing**

The Files API doesn't charge for its own operations. Uploading files, downloading files, listing files, getting file metadata and deleting files are all free. The charge arises when a file is put to use in the Messages API: file content that is used in a Messages request is priced as input tokens.